Seeing a trend as a chart without stepping out of a Claude conversation is possible when analytics results come back with inline charts. That feature, along with the choice of querying analytics in either natural language or HogQL, is what the Claude marketplace listing describes for the PostHog connector.